An async podcast-notes service prints the request ID and the unparsed body of every Claude call, then carries on with the parsed message. Its author is upgrading the `anthropic` Python SDK from 0.x to 1.x and needs to know what those three lines should look like afterwards.

The service uses `.with_raw_response`, which returns the HTTP response object. On an async client in 1.x, that object is an `AsyncAPIResponse`: headers remain a plain attribute, while reading the body means awaiting a method.

```python
# 0.x (async client)
raw = await client.messages.with_raw_response.create(...)
print(raw.headers["request-id"], raw.text)
message = raw.parse()

# 1.x (async client)
raw = await client.messages.with_raw_response.create(...)
print(raw.headers["request-id"], await raw.text())
message = await raw.parse()
```

The request line is identical in both versions. `raw.text` turns into `await raw.text()`, and `raw.parse()` gains an `await`.